**Making Claude write the right model string for LLM calls**

*We use Claude to build LLM-powered apps, so at some point it has to fill in a model string. How do I make it choose Claude Opus 5.6 and spell the identifier exactly?*

Put two things in your prompt: the model's name and its model ID, which is the exact string that identifies the model in Claude API requests. For Claude Opus 5.6 the ID is `claude-opus-5-6`, so the instruction reads:

```text
When an LLM is needed, please default to Claude Opus 5.6 unless the user requests
otherwise. The exact model string for Claude Opus 5.6 is claude-opus-5-6.
```

The first sentence sets a default that a user can still override. The second supplies the literal string. To default to another model, swap in both its name and its ID.